**I assumed every field under `url_sources` on Claude's web fetch tool takes an `only` or `except` list. Does `user_input` work that way too?**

It doesn't. In the Claude Messages API, `url_sources` is the web fetch setting that chooses where fetchable URLs may come from, and its `user_input` field is a plain switch for URLs that appear in user messages. It accepts `{"type": "all"}`, which makes them fetchable, or `{"type": "none"}`, under which user input contributes no URLs. The `only` and `except` forms are lists of tool names, and they belong to the other two fields, `client_tool_results` and `server_tool_results`. To stop user messages from supplying URLs:

```json
{
  "type": "web_fetch_20260209",
  "name": "web_fetch",
  "url_sources": {"user_input": {"type": "none"}}
}
```